**Q: Our organization set up a bucket for customer-owned storage a while back. For Enterprise Frontier Safeguards, must we create another, and can we migrate later if we reorganize projects?**

You can reuse it. On Claude Models on Google Cloud (Anthropic managed), Enterprise Frontier Safeguards (EFS, in beta) takes either the bucket that this organization already has or a new Google Cloud Storage bucket for this organization alone. Finish creating and testing the bucket before turning on EFS.

Migration is the harder part. As soon as a workspace uses the bucket, it's tied to the organization, you should treat that tie as permanent, and you can't delete its storage destination. If the reorganization calls for a different bucket, ask your Anthropic account team first.